# How to sequence an SDK upgrade and a reporting migration for a Claude spend dashboard

Suppose a Go service reads the Usage and Cost API to chart a Claude Console organization's spending. Two October 2026 releases affect it, and they are easier to test one at a time.

**Step 1: Decide the urgency.** The Usage and Cost API became a legacy API on October 29, 2026, as did the Claude Enterprise Analytics API endpoints `usage_report`, `cost_report`, `user_usage_report`, and `user_cost_report`. Anthropic kept all of them supported, so the dashboard does not need an emergency fix.

**Step 2: Upgrade the SDK in a change of its own.** Go SDK 2.0.0 shipped on October 21, 2026 and sends API version `2026-10-21`, released that day, by default. Review three things:

- the move to API version `2026-10-21`;
- the SDK's breaking changes that don't depend on the API version;
- the license, which became Apache 2.0 in place of the MIT License.

Scripts that use the `ant` CLI need the same review at version 2.0.0, and so do neighboring services on Python SDK 2.0.0, TypeScript SDK 1.0.0, C# SDK 13.0.0, Java SDK 3.0.0, PHP SDK 1.0.0, or Ruby SDK 2.0.0.

**Step 3: Move the reports.** The Usage and Cost Analytics API launched on October 29, 2026 in beta, so its requests carry the `analytics-usage-cost-2026-08-24` beta header. Token counts come from the first path below and spending from the second:

```
/v1/organizations/analytics/usage
/v1/organizations/analytics/cost
```

**Step 4: Rebuild the breakdowns.** Filter and group by model, workspace, or API key, or by the user or service account behind each request. The endpoints report for Claude Enterprise organizations as well as Claude Console ones, which helps a company that has both.